**Example `CreateTaskResult` response (MCP Tasks extension)**

`CreateTaskResult` is the task handle that a server can return for a `tools/call` request under SEP-2663, the Model Context Protocol (MCP) Tasks Extension proposal (created 2026-04-27, Final, kept as a historical record). In the proposal's example response, the task fields sit directly in `result`, beside `resultType`:

```json
{
  "jsonrpc": "2.0",
  "id": 1,
  "result": {
    "resultType": "task",
    "taskId": "786512e2-9e0d-44bd-8f29-789f320fe840",
    "status": "working",
    "statusMessage": "The operation is now in progress.",
    "createdAt": "2025-11-25T10:30:00Z",
    "lastUpdatedAt": "2025-11-25T10:40:00Z",
    "ttlMs": 60000,
    "pollIntervalMs": 5000
  }
}
```

`ttlMs` is the time-to-live from creation and `pollIntervalMs` the suggested polling interval, both in milliseconds.